The Compliance API's effective organization settings endpoint (`GET /v1/compliance/organizations/{org_uuid}/settings`) accepts one of the parent's linked organizations as its target, and the parent organization itself is not valid there. It returns an identical 404 Not Found in four cases: an unknown organization, an ID that is not a valid UUID, an organization outside your parent's tree, and a parent organization without access to the endpoint. A 404 therefore says nothing about whether the organization exists.